A graduate student automates slides for her lab meetings in Python. She cannot find a way to copy a slide, her styled headings turn plain when she replaces their words, and inserting the university's vector logo crashes the script.

The pptx skill in Anthropic's anthropics/skills repository names these as three things `python-pptx` won't do.

First, it cannot duplicate a slide; its only entry point is `add_slide(layout)`. The skill's own `scripts/add_slide.py` handles duplication instead.

Second, it does not preserve formatting through `text_frame.text = "..."`, which collapses the paragraph to a single unstyled run. Assigning `run.text` instead keeps the styling.

Third, it cannot read the SVG or EMF that most template art uses, and `add_picture` raises `UnidentifiedImageError`. To reuse a template icon or image, the skill suggests duplicating a slide or layout that already contains it.